**The `Research Progress:` checklist**

`Research Progress:` heads Anthropic's example checklist for an Agent Skill that performs analysis without code. Claude copies it into its response and tracks progress:

```
Research Progress:
- [ ] Step 1: Read all source documents
- [ ] Step 2: Identify key themes
- [ ] Step 3: Cross-reference claims
- [ ] Step 4: Create structured summary
- [ ] Step 5: Verify citations
```

Step 3 includes noting which document supports each point, and Step 4 organizes findings by theme. Step 5 confirms that every claim cites the correct source document; incomplete citations send the workflow back to Step 3.